Free-trial users of a résumé-review site get one agent-driven rewrite each, and the founder wants every rewrite held to $1.25. She also wants the log line for each job to record the cap that was actually applied.

A session budget in Claude Managed Agents (beta) covers both needs. With the Python SDK, she passes `budget` alongside the agent and environment IDs, then reads the value from the returned session:

```python
session = client.beta.sessions.create(
    agent=agent.id,
    environment_id=environment.id,
    budget={
        "type": "limit",
        "max_list_cost": {"amount": "125", "currency": "USD"},
    },
)
print(session.id, session.budget.max_list_cost.amount)  # sesn_01... 125
```

The printed `125` is in US cents, so any display for humans should show $1.25. The session stops issuing new model requests once its cost at public list rates reaches that total. On Amazon Bedrock, most session samples like this one need changes, so the Bedrock guide for Managed Agents comes first there.